`AWS_BEARER_TOKEN_BEDROCK` must be unset when the Anthropic Terraform provider (beta) runs with `platform = "bedrock"`, the setting for Claude Managed Agents on Amazon Bedrock. If it remains set, the provider stops. The AWS identity matters as well on this platform: run Terraform as an IAM role, not as an IAM user.